Halfway through a Terraform cleanup, a DevOps engineer named Lena sees Claude Code stop with `AWS credentials expired or invalid`, the message for an expired or rejected AWS session token on Claude Platform on AWS or the Mantle endpoint. She wants the shortest way back to work.

The fix depends on whether `awsAuthRefresh` is set. If it is, the error message names a command. Lena opens another terminal, runs that command, completes the browser sign-in and retries:

```bash
aws sso login --profile myprofile
```

That line is an example, so she uses whatever command her own message shows.

If `awsAuthRefresh` isn't set, she refreshes the AWS credential she uses herself, whether that is her SSO sign-in, access keys, API key or proxy token. Neither path applies when the hint says credentials are managed by this environment. Then she retries or contacts her administrator.